A backend developer has just shipped an invoice export feature with Claude Code. Two jobs remain today: writing the feature's documentation and fixing an unrelated login bug. He is unsure whether to keep the same session open for both.

Anthropic's general rule of thumb, from its April 15, 2026 session management guide, is to start a new session when starting a new task. The 1M context window makes longer tasks more reliable, such as building a full-stack app from scratch, but context rot may occur. Context rot is the degrading of model performance as context grows. By this rule the login bug gets a new session.

The documentation is a related task where some of the context is still necessary. He could start a new session for it, but Claude would have to reread the files just implemented, which would be slower and more expensive.